**Now that Claude Platform on AWS exists, is Bedrock the wrong way to use Claude? Does everyone have to switch?**

No. Claude Platform on AWS and Amazon Bedrock coexist, and which one fits depends on what your project needs.

Pick Claude Platform on AWS when you need AWS-native IAM access control and AWS billing together with full Anthropic API parity. Anthropic operates it, so its API surface matches the first-party Claude API on the same day, apart from some per-feature exceptions.

Pick Bedrock when what you need is Bedrock's own ecosystem. AWS runs that service as a partner, so expect a subset of features, release schedules that vary, and model IDs prefixed with `anthropic.`. A team that depends on the Bedrock ecosystem has a valid reason to stay there.